# Glossary: identity terms in the Usage and Cost Analytics API

These terms appear when you group the beta Usage and Cost Analytics API (`/v1/organizations/analytics/usage` or `/cost`) by identity. The `api_key_id` dimension applies only to Claude Console organizations.

**Actor.** The identity a request is attributed to. Grouping by `actor` returns an object whose `type` states the kind: user, service account, federated cloud identity, or API key. The key is the actor only when none of the other three is behind the request. Unattributable usage shows `actor: null`.

**Federated cloud identity.** An AWS or Google Cloud principal, seen by organizations that reach Claude through their cloud platform.

**Personal key, service account key.** Keys linked to a user or a service account. The linked identity is reported as `actor`, and the key's ID goes in `api_key_id`.

**Workspace key (legacy).** A key tied to no identity. It is its own `actor`, and its ID also fills `api_key_id`.

**Keyless request.** A request sent without an API key, reported with `api_key_id: null`. Examples are requests from the Claude Console, requests with a Workload Identity Federation token, and Claude Code use after a sign-in without an API key.

**Workload Identity Federation token.** Its usage is credited to the service account that the token acts as.

**Claude Code sign-in key.** An API key that Claude Code may create when a member signs in with their Claude Console account. It lives in the Claude Code workspace and its ID appears in `api_key_id`. The member is the `actor` under every sign-in method.

**Anthropic-managed service account.** An `svac_...` account that receives the token usage of some Claude Managed Agents sessions. You won't find it among the service accounts you create, and its usage has `api_key_id: null`.